**New to Cowork here. Where do my conversations and files actually end up? On my machine or somewhere else?**

That depends on where the session runs, and on Team and Enterprise plans Claude Cowork has two options. Sessions in the cloud run on Anthropic's infrastructure, and those sessions and their files are saved to your Claude account. Local sessions run on your own computer, and their conversation history is stored on that computer.

The difference matters to admins too: they can't centrally manage or delete local conversation history, and Anthropic's standard data retention policies don't apply to it.